**Timeline: two rounds of results with programmatic tool calling in the Claude Messages API**

Programmatic tool calling lets code running in the `code_execution` tool call your client tools, the ones your application executes. This timeline follows a case where that code needs two lookups in sequence, on requests without Resumable Messages (beta).

**Response 1.** The `stop_reason` is `tool_use`. The content has a `code_execution` block with no result and a client `tool_use` block whose `caller` field names it. The shape matches a response where a server tool such as web search was deferred, but the state differs. A deferred tool has not begun, while this code has started and is paused for your answer.

**Request 2.** Send the earlier messages, the response's `content` unchanged as an `assistant` message, a user message of `tool_result` blocks (one per client call), and the same `tools`. That user message is built exactly as for a deferred server tool. Also pass back the `id` from the response's `container` field. The results resume the paused execution.

**Response 2.** The code asks for its second lookup, so `stop_reason` is `tool_use` again and the `code_execution` block still has no result. This is expected: that result block comes only once the code completes, which can take more than one round.

**Request 3, first attempt.** A developer adds the sentence "Please be brief" after the `tool_result` block. The API answers with a 400 `invalid_request_error` that includes `only tool_result blocks are allowed`.

**Request 3, corrected.** With the sentence removed, the code finishes and its result block arrives.

**Afterward.** Once a response's `stop_reason` is neither `tool_use` nor `pause_turn`, the sentence can go into the same `messages` list as a new user message.